**`actor` and `resolved_by` in `SpendLimitIncreaseRequest`**

`actor` and `resolved_by` name the two parties to a spend limit increase request in the Claude API's `SpendLimitIncreaseRequest` object. `actor`, of type `SpendLimitIncreaseRequestActor`, records who submitted the request. `resolved_by`, of type `SpendLimitIncreaseRequestResolvedBy`, records who approved or denied it and may be `null`. In an example response, either field has this shape:

```json
{
  "deleted": true,
  "email_address": "email_address",
  "name": "name",
  "type": "user_actor",
  "user_id": "user_01WxYzAbCdEfGhJkMnPqRsTu"
}
```